Sam, who owns a small bakery, added Claude while costing recipes in Google Sheets. Now he wants help with a wholesale pitch in Slides and a staff handbook in Docs, so he goes back to the Marketplace looking for two more add-ons.

There is nothing more to install. One install of Claude for Google Workspace from the Google Workspace Marketplace adds Claude to Google Docs, Sheets, and Slides. The extension is in beta for Pro, Max, Ultra, Team, and Enterprise plans, and it needs a Google account that is allowed to install Marketplace apps. Sam opens the deck or the handbook and goes to Extensions > Claude > "Open Claude". Files that were already open at install time need a reload before Claude shows up in the menu.